**Q: I thought the limited sandbox restrictions only begin in December 2026. Why do I get a 403 saving an MCP OAuth credential now?**

Some errors are in force before December 14, 2026, and this may be one. In Claude Managed Agents (beta), creating or updating an `mcp_oauth` vault credential from a `limited` cloud sandbox already fails with 403 when the request includes a `refresh` block, named `Refresh` in the C# and Go SDKs. The key's organization makes no difference. Validating an `mcp_oauth` vault credential from that sandbox already fails as well: a key from the session's organization gets 400, and another organization's key gets 400 or 403.